A consultant who builds slide templates for banks fills them with bright yellow boxes describing what belongs in each area. One comes back with real numbers typed straight into a yellow box, and he asks whether that counts as finished.

Under the pitch-deck skill in Anthropic's anthropics/financial-services repository, which populates investment banking PowerPoint templates, it does not. The skill's Final Quality Checklist requires that the final deck contain no colored instruction boxes and no placeholder boxes retained with data dumped inside them. Placeholder instruction boxes, the colored shapes holding guidance text, must be reformatted or removed.

The skill gives its reason in one line: "The placeholder tells you WHAT to create, not HOW to format it." Placeholder colors are deliberately distinct to signal "replace me." For data dumped into such boxes, the listed fix is to delete the colored instruction boxes and create new, properly formatted content.